**Decision guide: lining up Claude's coordinates with your input**

Claude's pixel coordinates describe the image as Claude processed it, after any resizing to fit the model's limits. The right way to align them with your own surface depends on how the image reaches the Claude API.

**You control the image.** Resize it to the size Claude would use before uploading, and apply the returned coordinates directly to the image you sent.

**The image arrives from an upstream system you can't change.** Let the API resize it and correct the output. Feed the upload's width and height to the `resized_size` reference helper, which computes the dimensions Claude processed, then express each returned point as a normalized coordinate or map it onto the original image.

**The input is a PDF.** Rescaling after the fact does not apply, because it needs the pixel dimensions of the uploaded image, and PDF pages are rasterized server-side at sizes you don't control. Rasterize the pages to images yourself and pre-resize them.

**The image is a screenshot or zoom image for the computer use or browser use toolset.** Automatic resizing is unavailable here. A `tool_result` image larger than the model's limits is rejected with a validation error. Your application has to downscale it before returning it, and afterward scale the coordinates Claude returns up to the screen's dimensions.